`tool_use` blocks, which hold Claude's requests to run user-defined tools, are not limited to one per response in the Claude API. Claude can request multiple tools in a single response. An application that receives several requests should handle every one of them before continuing the conversation. The results are not spread over separate messages: all of them go back together in a single `user` message.